Granting a spend limit increase request for an organization is a POST to `/v1/organizations/spend_limit_increase_requests/{spend_limit_increase_request_id}/approve`. With the Anthropic Go SDK, the request ID is passed as a string and the body is an `anthropic.OrganizationSpendLimitIncreaseRequestApproveParams` value. The reply has a dedicated type, `*anthropic.OrganizationSpendLimitIncreaseRequestApproveResponse`. The method that performs this is `Approve`, on `client.Organization.SpendLimits.IncreaseRequests`.

```go
// client is the SDK client, ctx is a context.Context, requestID is a string
var body anthropic.OrganizationSpendLimitIncreaseRequestApproveParams
resp, err := client.Organization.SpendLimits.IncreaseRequests.Approve(ctx, requestID, body)
```